A platform engineer looks after the repositories that dozens of developers push to all day. When the security team proposes an AI review of that code, he asks two things: will it touch the working repositories, and what is left running afterward?

Rubrik Code Guardian answers both with its secure scanning feature. The service, which uses Claude to review GitHub or Azure DevOps code for exploitable vulnerabilities, does not run its review on the live repositories. Its Claude Marketplace listing says that reviews run from an air-gapped copy, meaning a copy kept separate from the live systems, in an isolated environment. That environment is removed when the run ends. The stated result is that the customer's live repositories stay untouched, which is the assurance the engineer wanted for his developers' daily work.